`agent.query` is the root span of a user turn in the traces that Claude for M365 add-ins (Excel, PowerPoint, Word, Outlook) send to an organization's custom OpenTelemetry collector. It holds the prompt. The add-in sends each span when that span ends, and `agent.query` ends with the turn: when Claude finishes, the user presses Stop, an error ends the turn, or the user starts a new chat. The collector therefore gets the prompt at the end of its turn.